**The `reason` field of a dropped thinking block**

The `reason` reported for a dropped `thinking` block on the Claude API names the cause, and three values cover three different situations:

- `model_binding_mismatch`: the model handling the request cannot read blocks from the model that produced this one.
- `prefix_binding_mismatch`: the conversation before the block was edited while `prefix_mismatch_behavior` was `"drop_block"`.
- `organization_binding_mismatch`: a Claude Sonnet 5.5 block was sent by an account other than its producer or one linked to it.

The first points at model selection, the second at history handling, the third at account routing.